`claude plugin eval`, the Claude Code command that scores a plugin against test cases, has a git requirement that applies only when git is installed. In that situation the version must be Git 2.31 or later, and an older git makes the command stop before it runs any case. On a machine with no git at all, the command runs normally. Check the installed version like this:

```bash
git --version
```